`subagentPromptCacheTtl` (Claude Code v2.1.242 or later) sets the prompt cache lifetime for requests outside the main conversation, such as subagents and workflows, and other controls can outrank it. Claude Code applies this order, highest first:

1. `FORCE_PROMPT_CACHING_5M`, ahead of everything else
2. `CLAUDE_CODE_SUBAGENT_PROMPT_CACHE_TTL`
3. the `subagentPromptCacheTtl` settings key
4. `ENABLE_PROMPT_CACHING_1H`, which asks for the one-hour lifetime on every request